A shift calendar dropped into Claude for Manufacturing setup may appear to show when the production day begins, but Claude is still told to ask that boundary directly in Step 4. Other values found in a plant's files also wait on the user. Each carries the label *inferred, from <file>*, stays out of any findings table that would present it as settled, and is put in its own step as a *confirm or correct* question with the file named. Only the user's yes ends its inferred status. The `onboarding` skill calls this rule "Mined is not confirmed."